**Fixing `The list of installed plugins (installed_plugins.json) could not be read`**

This Claude Code error blocks the replacement of your plugin marketplace with the one your organization declares in managed settings. Start diagnosing it in your shell:

```shell
claude plugin list
```

If the output reports a record that this version of Claude Code can't read, follow the fix for that error. Otherwise, make `~/.claude/plugins/installed_plugins.json` readable again, for example by fixing its JSON or restoring it from your own backup. Whichever fix applies, start a new interactive session afterward so Claude Code can replace the marketplace.